**How Claude Code skills use context**

Skills in Claude Code, the procedures saved at `.claude/skills/<name>/SKILL.md`, are lighter on context than `CLAUDE.md` when it comes to team procedures. For a skill that Claude is able to start on its own, Claude sees the name and description in every session. It reads the full file only when the task calls for it. A long release procedure stored as a skill therefore puts no such weight on an unrelated bug fix, whereas the same text in `CLAUDE.md` would be loaded for that fix too.